# Review of two draft reports about Claude Tag federated connections

A colleague drafted two reports for the Anthropic account team about failures in Claude Tag's federated agent access, the feature that lets Claude present an identity token to your own systems. These are the review comments.

**Draft 1: authorization server rejects the grant**

The draft reads: "Claude got an error. Our server returned `{"error":"invalid_grant"}`. Full request body attached."

- *Blocking:* the request body holds a token. Claude sends the grant as a form-encoded `POST` with `grant_type=urn:ietf:params:oauth:grant-type:jwt-bearer` and the identity token in `assertion`. Remove that value, since a token itself must never be sent.
- *Keep:* the logged exchange. For an authorization server, Anthropic asks for both the request and the response that your server logged.
- *Change:* "Claude got an error" is too vague. Quote Claude's error text, here `injection failed`, with its HTTP status of 502, and add the connection's name if the error shows one.

**Draft 2: gateway refuses the request**

The draft reads: "Our gateway rejected Claude's request. I can paste the token so you can decode it."

- *Blocking:* delete the offer. Anthropic doesn't need the token, because its own logs record why a token was refused or not issued. The time of the request and the connection name are enough to locate that entry.
- *Missing:* the gateway's evidence. A report about a gateway connection includes the relevant line from your gateway's log, with any token in that line removed.